**Q: I saw something called Jedify while browsing plugins for Claude. What is it supposed to be?**

Jedify is a plugin listed in the Claude marketplace at claude.com/marketplace/plugins/jedify, and its page has an "Add to Claude" link. The listing sums it up as "Governed, live business context for you and your agents - so they reason and act on your organization’s trusted data, definitions, and knowledge." By that description, Jedify serves two audiences: the person using it and that person's AI agents. The stated purpose is for those agents to base their reasoning and their actions on the data, definitions and knowledge that the organization trusts.